Taskaid, the task management and day planning workspace listed in the Claude marketplace, lets Claude search a user's tasks once it is connected. The search can go by four things: state, list, text or day. Beyond searching, Claude can open a single task and read it in full, and the full reading includes the note attached to that task.